**Troubleshooting: stalls and early exits in a TypeScript Agent SDK session**

These entries concern the Claude Code subprocess that the TypeScript Agent SDK launches.

*A request is aborted partway through its response.* The stream watchdog may have fired. It aborts a request when headers came back but the body then stopped streaming. All providers have it on by default. `CLAUDE_STREAM_IDLE_TIMEOUT_MS` sets the wait, and `CLAUDE_ENABLE_STREAM_WATCHDOG=0` disables the watchdog.

*A background subagent's task is marked failed but carries some output.* This matches the subagent stall watchdog, configured by `CLAUDE_ASYNC_AGENT_STALL_TIMEOUT_MS`. Its timer restarts with every stream event. When it expires, Claude Code aborts the subagent and reports the stall to the parent. If the subagent was running in the background, Claude Code also marks the task failed and attaches whatever partial result exists.

*The host application kills sessions that run through a gateway.* A gateway behind `ANTHROPIC_BASE_URL` can hold a response open with keep-alive pings. While the stream watchdog waits that response out, a host that sets `includePartialMessages` continues to receive `ping` stream events. Count those frames as signs of life instead of timing the session out for silence. Check the version too: before Claude Code v2.1.257, the frames ended 5 minutes after the last real stream event.

*An overnight run gives up during a long outage.* Set `CLAUDE_CODE_RETRY_WATCHDOG=1` so that transient capacity errors keep being retried. On Claude Code v2.1.199 or later, that setting also lifts the cap of `15` on `CLAUDE_CODE_MAX_RETRIES` and makes `300` the default number of retries for other transient errors.